**A pairing session on pausing an agent mid-build**

Priya and Tom maintain a coding agent that uses async tools on the Claude Messages API. Their `build` tool gets an immediate `tool_result` with `status: "running"`, and the real result follows minutes later.

**Tom:** A user closed the app halfway through a build. Does the API reject the conversation later because that call never finished?

**Priya:** No. The API never demands that an async call reach an end. We're allowed to walk away on a cancel or a process shutdown.

**Tom:** So we save `messages` and leave it.

**Priya:** Think about tomorrow, when the user reopens the thread and we send it again. The newest result for that call still says `running`. Claude might sit waiting for a build result that nobody will send.

**Tom:** What if the build server finishes and we can fetch the outcome tomorrow?

**Priya:** That's the exception. If we can still deliver the real outcome, the call can stay open. Otherwise we end it with a `failed` result.

**Tom:** That means an API request during shutdown.

**Priya:** It doesn't. We've stopped working on that conversation, so writing the result into the stored `messages` is enough, and it counts from the next time the conversation is sent. It's different when the conversation goes on and we drop a single call. Then the `failed` result travels in our next request, and the separate rules for server tools apply if Claude's last response has a server tool call or MCP connector call without a result.

**Tom:** And marking it `failed` kills the build?

**Priya:** It only tells Claude the call has ended. The build keeps running until our code cancels it.